# How to list a workspace's service accounts with curl

This procedure uses the Claude API's List Service Account Workspace Members endpoint, which returns the service accounts that are members of one workspace.

**1. Get the right credential.** The endpoint only works with an OAuth access token that carries the `org:admin` scope. Obtain one by running `ant auth login --scope org:admin`, or through a workload identity federation rule. An Admin API key is not accepted here.

**2. Request the first page.** Put the workspace's ID in `WORKSPACE_ID` and send the token as a bearer credential:

```bash
curl https://api.anthropic.com/v1/organizations/workspaces/$WORKSPACE_ID/service_accounts \
    -H 'anthropic-version: 2026-10-21' \
    -H "Authorization: Bearer $ANTHROPIC_API_KEY"
```

Despite the variable's name, `ANTHROPIC_API_KEY` has to hold the `org:admin` OAuth access token from step 1. The `anthropic-version` header is optional.

**3. Choose a page size if 20 is not enough.** Without a `limit` query parameter, each page holds up to 20 results. Any value from 1 to 100 is allowed, so `?limit=100` gives the largest pages.

**4. Follow the cursor.** Read `next_page` in the response. If it is a string, send it back unchanged as the `page` query parameter:

```bash
curl -G https://api.anthropic.com/v1/organizations/workspaces/$WORKSPACE_ID/service_accounts \
    --data-urlencode "limit=100" \
    --data-urlencode "page=$NEXT_PAGE" \
    -H 'anthropic-version: 2026-10-21' \
    -H "Authorization: Bearer $ANTHROPIC_API_KEY"
```

Here `NEXT_PAGE` holds the value from the previous response. The cursor is opaque, so it is passed along as received.

**5. Stop at null.** A `next_page` of null means that no more results remain.